**Briefing: The Internet Computer listing on the Claude marketplace**

The Claude marketplace carries a listing titled Internet Computer, at claude.com/marketplace/plugins/icp. The integration it presents is called ICP MCP, where ICP is the abbreviation for Internet Computer. Its one-line summary reads: "Ask questions and perform actions across Internet Computer (ICP) apps using your Internet Identity." The listing includes an "Add to Claude" link.

*What it connects.* ICP MCP links Claude to two things: ICP applications and Cloud Engines.

*What a user can do.* According to the listing, four kinds of work are available directly from a conversation with Claude:

1. Discovering apps and their services.
2. Querying app data.
3. Making authorized updates.
4. Creating and deploying new ICP apps.

*Whose identity is used.* Internet Identity is the part of the arrangement that lets Claude act on the user's behalf. When Claude does so, it uses the identity that the user holds for that particular app, which the listing calls the "app-specific identity".

*Limits.* The listing states two. First, an app that already exists must explicitly enable agent access, so having an Internet Identity does not by itself open every ICP app to Claude. Second, financial transactions are unsupported, and the listing gives no exception to that rule.